The runbook at a freight-insurance broker includes a step that reads "wait for a server upgrade before using any new Claude model." Its claims-triage agents run on the broker's own servers and call Amazon Bedrock, and a new hire wonders whether the wait is needed.

Usually it isn't. With self-hosted Claude Managed Agents, a server whose `inference.provider` is `bedrock` (Amazon Bedrock) or `anthropic` (the Claude API) looks up a model newer than its release in the provider's model list. In most cases no setting has to change, and the agent just names the model by its Claude API ID.

Saving the agent shows whether the lookup worked. If the server hasn't found the model, the save fails with `model is not supported`. The causes to check are a model list the server can't read and, on Bedrock, a model listed under another ID.